**Naming the parties in an MCP conversation**

Messages and data in a conversation have a sender or a recipient, and version 2026-07-28 of the Model Context Protocol (MCP) labels that party with one of two strings: `"user"` or `"assistant"`. The same values appear in the `audience` annotation, where `["user", "assistant"]` marks content that is useful for both. The type holding these two values is called `Role`.